A platform engineer at a furniture retailer generates a catalog of every external API path the company's automation calls, with a short data-handling note beside each. A new deployment job that sets up Claude's access to private warehouse tools has added `/v1/tunnels` to the list, and its note is blank.

That path belongs to MCP tunnels on Claude Platform, a research preview feature that connects a workspace to private Model Context Protocol (MCP) servers. The feature's data handling status names `/v1/tunnels` as its applicable endpoint. The status has two parts: not eligible for zero data retention (ZDR), and not eligible for HIPAA.

The catalog note can therefore read: "`/v1/tunnels`, MCP tunnels, research preview; ZDR not eligible; HIPAA not eligible." For the data-flow boundary and subprocessor details, the engineer can point to the tunnels' security model, under which Cloudflare acts as a subprocessor.